**Microsoft's Researcher agent and Claude Opus 4.1**

Researcher is the reasoning agent that Microsoft offers in Microsoft 365 Copilot. Its purpose is complex, multistep research, and it draws on three kinds of material. The first is the web, and the second is trusted third-party data. The third is the user's own work content, which includes emails, chats, meetings, files and more.

Claude came to Researcher as part of a wider launch. Microsoft announced on September 24, 2025 that Claude models were available in Microsoft 365 Copilot, a step that Anthropic described as bringing Claude to millions of enterprise users through Microsoft's productivity platform. As of that launch, Claude Opus 4.1 could power Researcher, and a user who had opted in could select it as the preferred model.

Anthropic's announcement gave three examples of the in-depth work that Researcher powered by Claude Opus 4.1 could be used for:

- building a detailed go-to-market strategy
- analyzing emerging product trends
- creating a comprehensive quarterly report

In each of these cases, the change on September 24, 2025 was model choice: the person doing the work could now decide which model powered Researcher.